**Q: I thought the Claude Code GitHub Action always needs someone to type @claude. Can it run with nobody mentioning it, and will it comment?**

A mention isn't always needed. When the workflow supplies a `prompt` input, the Action runs in automation mode and Claude works on that prompt without waiting for anyone to tag it. The checks on who can trigger a run still apply: on issue and pull request events the triggering user needs write access, and bot actors are rejected unless listed in `allowed_bots`.

Commenting has conditions in this mode. Claude can post to the issue or pull request when two things hold: the prompt tells it to, and it has a tool capable of posting. If you expected a comment and got none, check both.